# Specification: a pre-upload validator for EFS Safety Case responses on Amazon Bedrock

**Background.** With Enterprise Frontier Safeguards (EFS) on Amazon Bedrock, automated review that finds possible misuse places a Case file, listing the flagged transcripts, under `review-cases/` in the storage bucket. Whoever holds the bucket reads those transcripts, investigates the Safety Case and saves a JSON response. A team can build a small checker that runs before that save.

**A passing input:**

```json
{
  "schema_version": 1,
  "case_id": "<id from the Case file>",
  "submitted_at": "2026-12-17T19:12:40Z",
  "determination": "no_violation",
  "policy_categories": [],
  "verdicts": []
}
```

**Rules to enforce:**

1. *Only the six fields above.* Reject anything extra, such as a reviewer's note or an internal ticket number. A response that carries other fields is dropped.
2. *File name.* The destination is `review-responses/CASE_ID.json`, where `CASE_ID` is the Case's ID, the same value that goes in `case_id`.
3. *Violations.* A confirmed violation uses `determination` of `violation`. Its `policy_categories` are copied from the Case, limited to those the reviewer confirmed, and number four at most.
4. *Fallback category.* Accept `other`, which is used when none of the Case's categories fits.
5. *Deadline.* Warn as the seventh calendar day after the Case's arrival approaches, because the response is due within 7 calendar days.

**What is at stake.** An end customer whose Safety Cases go unanswered, when Anthropic also can't reach the platform serving them, might lose access to the models that EFS covers. The platform then has to request access back through its Anthropic account team.